Message Batches API requests on Claude Platform are retried automatically when they fail because the key management service holding the workspace's customer-managed key (CMEK) can't be reached. The CMEK is the encryption key you hold in AWS KMS, Google Cloud KMS or Azure Key Vault. Retries continue until one of two things happens: the key becomes available, or the batch expires. An outage that outlasts the batch therefore ends the retrying.